About 735 input tokens per tool definition, plus 466–499 tokens in the system prompt: these are the overhead figures for estimating the cost of an older Claude computer use integration. The 735 measurement was taken on `computer_20250124`. Don't use them for `computer_toolset_20260801`, which has a different overhead. They describe only the two earlier beta tool versions, `computer_20250124` and `computer_20251124`.